**`invalid_request_error` beyond status 400**

`invalid_request_error` is the Claude API type listed for status 400, where it flags an issue with the format or content of a request. It isn't exclusive to that status. The API might also use it for other 4XX codes that its error list doesn't cover. The list names 400, 401, 402, 403, 404, 409, 413 and 429 in the 4XX range.